**What does a working Python request with the `pptx` Agent Skill look like?** *I have the pieces in my head but not how they fit in one call.*

Create a client with `anthropic.Anthropic()` and call `client.messages.create`. The Skill is named in `container`, and the code execution tool it depends on is named in `tools`:

```python
client = anthropic.Anthropic()

response = client.messages.create(
    model="claude-opus-5-6",
    max_tokens=4096,
    container={
        "skills": [{"type": "anthropic", "skill_id": "pptx", "version": "latest"}]
    },
    messages=[
        {"role": "user", "content": "Create a presentation about renewable energy"}
    ],
    tools=[{"type": "code_execution_20250825", "name": "code_execution"}],
)
```

This Claude Messages API call asks `claude-opus-5-6` for a presentation on renewable energy. The `type` value `anthropic` marks `pptx` as one of Anthropic's pre-built Skills. `type` and `skill_id` are required, while `version` is optional.